**`ActionsManager.watchTemplates(onChange)`**

`watchTemplates(onChange)` monitors the actions directory in the email-agent demo of anthropics/claude-agent-sdk-demos (Actions Specification v2, TypeScript), using `watch` from `fs/promises`. Any event on a file ending in `.ts` makes it reload every action template through `loadAllTemplates()`, not just the file that changed. The resulting array of template configs is passed to the `onChange` callback.

```typescript
const watcher = watch(this.actionsDir);

for await (const event of watcher) {
  if (event.filename?.endsWith(".ts")) {
    const templates = await this.loadAllTemplates();
    onChange(templates);
  }
}
```